**Which endpoint lists my running async tool calls, and what's the timeout?**

*I figured the Claude Messages API holds the connection and tracks pending jobs for me once I mark a tool call as running.*

It does neither, and it enforces no timeout on the call. With async tools, the Messages API holds no connection open during a wait, measures no timeout, and gives no report of which calls are still running. All it knows about a call's state is what it reads in the conversation.

That leaves four jobs to your application: running the work, keeping its own record of the running calls, doing the waiting, and sending each result once it is ready. Plan for that bookkeeping in your tool loop.